**Example SMART v2 scopes and what they grant**

`patient/Observation.rs` is a SMART v2 scope that grants read (r) and search (s) on Observations for the current patient. Replacing the resource with the wildcard gives `patient/*.rs`, which covers reading and searching all resources for that patient. `user/Encounter.cruds` grants create, read, update, delete and search on Encounters the user can access, and `system/*.rs` lets a backend service read and search all resources. These SMART on FHIR examples appear in the fhir-developer skill of Anthropic's Claude for Healthcare plugin.